**Per-organization prerequisite for Enterprise Frontier Safeguards**

Enterprise Frontier Safeguards (EFS), in beta, is approved for a whole company but usable on Claude Platform only by organizations linked to that company in the Verification Portal. An unlinked organization can't use it. Linking deserves care, because the company can't remove a link by itself. If the setup prompts don't offer to link an organization that the company needs and give no reason for the omission, the next move is to contact Anthropic support.